**Q: Checking my reading of `anthropic_beta_spend_limit`: the `inherited` revert case has no fields inside it, right?**

Right. In the Anthropic Terraform provider, the nested schema for `auto_raise.reverts_to.inherited` on the `anthropic_beta_spend_limit` resource lists no attributes of its own. `auto_raise.reverts_to` is the read-only description of what happens when Anthropic reverts an automatic raise on a Claude Enterprise member's per-user limit, and the `inherited` variant stands for the outcome where the limit is removed so an inherited one applies again. The other variant differs: `auto_raise.reverts_to.amount` carries a read-only String attribute, `amount`, holding the per-user limit the member had before the raise.